An engineering firm is building an assistant that reads an entire bridge project's specifications in one pass and drafts a long technical review. The team wants a very large input, a long output and a highly capable model that an ordinary customer can call.

Claude Fable 5 fits. Anthropic launched it on June 9, 2026, as its most capable model open to all customers at that time. It supports a 1M token context window by default, up to 128k output tokens, and always-on adaptive thinking, a reasoning mode that stays enabled on every request. The model ID goes in the request:

```json
"model": "claude-fable-5"
```

Claude Mythos 5 (`claude-mythos-5`) launched the same day with the same 1M context window, 128k max output tokens and always-on adaptive thinking. It is for Project Glasswing participants, so a firm outside that program chooses Claude Fable 5.